**Q: Our project lists the Agent SDK as a dependency. A teammate says we now have to run `npm ci` outside Claude Code's sandbox. True?**

Your teammate is right, for macOS and Linux. Claude Code 2.1.346 changed the sandbox on those two systems to keep Claude Code's own program read-only. Because of that, the changelog tells projects that install Claude Code or the Agent SDK to do this work outside the sandbox:

```bash
npm ci
```

The same guidance applies to updating that package: do it outside the sandbox. The condition is that your project installs Claude Code or the Agent SDK, which yours does.